Every few minutes, a cron job restarts a city library's catalog-tagging daemon. Someone added it out of fear that the process would keep using an expired SPIRE token after the sidecar had written a new one.

The restarts can go. The daemon calls the Claude API through Workload Identity Federation, with `ANTHROPIC_IDENTITY_TOKEN_FILE` pointing at the file where spiffe-helper stores the JWT-SVID, the signed identity token from SPIRE. The Anthropic SDK reads that file again on every token exchange, so each exchange uses the most recently rotated SVID.

The exchange returns a second credential, the Anthropic access token, and the SDK refreshes it automatically before it expires. One long-lived client is therefore enough. What does need to keep running is spiffe-helper, which in daemon mode (its default) refetches the JWT-SVID before expiry. This file-based approach works in every SDK language.